**Q: Someone posted a voice clip in Slack. Can Claude Tag tell what was said?**

It can when Slack has a transcript of the clip. The Claude changelog entry of October 14, 2026 says: "Claude reads Slack's transcript of a voice clip when Slack has one." What Claude Tag reads is therefore the text that Slack produced, and the behavior is conditional on that transcript existing. Voice clip transcripts were one of two additional changes in the release that brought beta support for Slack Connect channels, which are channels shared with another organization. The other was a private Allow once / Deny card for connector actions that need a user's approval.